**From a code change to maintainer review**

Review from maintainers is requested last, once all CI checks pass on the pull request. The work starts on a new branch created from `main`, for example with `git checkout -b feature/your-feature-name`. Changes are committed next, and the example message is "feat: add new feature". Before pushing the branch and opening the pull request, the contributor runs `bun test`, `bun run typecheck` and `bun run format:check`. This is how changes are submitted to Claude Code Base Action, the GitHub Action that runs Claude Code in GitHub Actions workflows.